Lena administers one of her engineering firm's Claude organizations. She tries to create a single key that will work across all of the firm's organizations and finds that she no longer can. Her firm never signed up for any new management feature, so she suspects a fault.

It is an intended change. With the general availability of Claude's centralized management, admins of individual organizations can no longer create Compliance API keys that work across every organization. The restriction applies even if the company hasn't enrolled in centralized management, which is why Lena is affected.

If her firm enrolls with a Claude Enterprise organization, an owner of the parent organization, the level that sits above the individual organizations, can create such keys. Setup starts at admin.claude.com, and enrollment can't be undone.